**Read, Edit, Glob and Grep: Claude Code's dedicated tools**

Read, Edit, Glob and Grep are dedicated tools in Claude Code with bash equivalents: `cat`, `sed`, `grep` and `find`. Claude Code 2.1.31 (February 4, 2026) improved its system prompts to guide the model more clearly toward those four tools, which reduced unnecessary bash command usage. An earlier release, 2.1.21 (January 28, 2026), had already improved Claude Code so that Claude preferred the file operation tools Read, Edit and Write over cat, sed and awk.